**`export VOYAGE_API_KEY` and who reads it**

`export VOYAGE_API_KEY` places a Voyage AI model API key, created in MongoDB Atlas, into the shell environment:

```bash
export VOYAGE_API_KEY="<your model API key>"
```

The variable is a convenience with two consumers. In Python, `voyageai.Client()` picks it up automatically when called with no arguments. In a terminal, a cURL command can refer to it as `$VOYAGE_API_KEY`, for instance in `-H "Authorization: Bearer $VOYAGE_API_KEY"`. Python code that does not rely on the variable has an alternative, which is to write `voyageai.Client(api_key="<your model API key>")`.